Someone who wants a complete Tres Finance ledger, for a first-time or complete onboarding or a historical backfill, needs the whole transaction history along with current balances and has to accept a slower run. Someone who wants only a fresh snapshot, or is preparing a quick balance validation, can skip transactions and finish much faster with current asset balances alone. A Commit, the platform's on-chain data collection step, covers both cases. The tres-data-collection-commit skill of the TRES Finance plugin calls the first mode Full data collection and the second Balances only.